**Q: My week is split between untangling an old module and shipping a new feature. Which official Claude Code plugins fit those two jobs?**

Each job has its own plugin. For the old module, look at code-simplifier, which is best for code refactoring and simplifies code while preserving its functionality. For the new work, feature-dev is best for feature development and provides an end-to-end feature workflow with agents. The claude-automation-recommender skill's plugins reference, part of the claude-code-setup plugin in anthropics/claude-plugins-official, lists both in its Development & Code Quality group. You can install them by name:

```bash
/plugin install code-simplifier
/plugin install feature-dev
```